**Q: Our OAuth library supports RFC 9126 as an optional toggle, off by default. Leave it off for Claude Linked billing?**

Turn it on. Pushed authorization requests (PAR, RFC 9126) are required for Linked billing in Claude Platform OAuth, which is in beta. The flow has two steps:

1. Your back end sends the authorization parameters in an authenticated `POST` to `https://auth.claude.com/v1/oauth/par` and gets back a `request_uri`.
2. You use that `request_uri` in the browser redirect to the approval page at `https://auth.claude.com/oauth/authorize`.

A `request_uri` that has expired or was already used makes `auth.claude.com` show an error page without redirecting the browser. In that case, start over with a new pushed authorization request.